Capping what each member of an organization can spend calls for the Spend Limits API, and labeling claude.ai projects with project tags (the Claude Enterprise beta feature for grouping usage and cost) is the wrong tool for it. Adjusting how Claude is configured in Slack is a separate task again, handled by the Claude Tag API. The word "tag" appears in both names, but the Claude Tag API is unrelated to project tags.